Olu's chat tool for a bike repair shop breaks out of its loop after the first reply so that the mechanic can read it, and he assumes the work is over at that point. With the Anthropic Python SDK's tool runner, the iterator returned by `client.beta.messages.tool_runner()`, leaving the loop early does not end the runner. He has two follow-ups to choose from. If the mechanic wants to continue, `runner.until_done()` resumes the runner and returns the final message. If the mechanic cancels and the runner will not be resumed, `runner.close()` stops it and also ends its OpenTelemetry span.

```py
for message in runner:
    break

if keep_going:
    final = runner.until_done()
else:
    runner.close()
```

Here `keep_going` is Olu's own flag. On the async runner, the closing call is written `await runner.close()`.